**`\\server\share` paths and failed drops in a Cowork project**

A `\\server\share` path among the items you drag into a Cowork project blocks the whole drop: none of the files or folders are added. For items that can't be added in general, the app reports the failure by naming up to three of them and giving a count of the rest.